A landscaping contractor wants to know whether this spring went better than last spring. He needs figures for a span that he picks himself, set against the same months a year earlier, and he wants a way to dig further if one number looks odd.

According to its Claude marketplace listing, the Xero plugin surfaces real-time financial summaries with flexible date ranges and year-over-year comparisons, meaning one period compared with the same period a year before. The listing also says that the summaries come with links back to Xero for deeper analysis. The contractor can ask Claude for his results from March through May beside the previous year's, and when a figure needs a closer look, he can follow the link into Xero itself.